**Choosing a model whose mid-loop reasoning has a fixed home**

For an agent debugger that displays what Claude reasoned between one tool call and the next, 14 models on the Claude API always deliver that reasoning in one place. They are Claude Sonnet 5.5 and 5.6; Claude Opus 4.7, 4.8, 5, 5.5, and 5.6; Claude Fable 5, 5.1, and 5.2; and Claude Mythos Preview, Mythos 5, 5.1, and 5.2. On each of them, that place is the thinking blocks of the response.